**If PR Steward fixes my failing checks while I'm away, will it go ahead and merge too?**

It is not meant to. PR Steward, a beta agent in Anthropic's Claude Ship, works in the cloud on review feedback, failing checks and merge conflicts, so review doesn't have to wait for a developer to come back. Anthropic says the agent is designed to leave approving and merging to your team. That is a statement of design, and Anthropic pairs it with advice: use branch protection to require the approvals you want before anything merges.